**The user just asked for replies in French. The chat is compacted and has thinking I want to keep. Must I rewrite `system`?**

Leave `system` alone and append the instruction to `messages`. In a compacted Claude API conversation, thinking in kept turns (the turns after the compaction block) depends on `system` and `tools` staying the same, so editing either parameter can invalidate it on preserved-thinking models like `claude-opus-5-6`. Appending works for a new instruction and also for changing which tools are available. Placement matters: a `role: "system"` message belongs directly after your new `user` message, never before or between the kept turns, where it invalidates every kept thinking block after it. Compaction with preserved thinking is in beta and uses the `compact-2026-09-04` header.